The clinical-trial-protocol skill in Anthropic's anthropics/healthcare repository says in its Section 10.6 guidance when a DSMB/SMC (data and safety monitoring board or safety monitoring committee) is required: high-risk studies with mortality/morbidity endpoints, serious toxicities, vulnerable populations, blinded trials with interim analyses, large multi-site trials, and NIH-funded studies on a risk basis. It is not required for low-risk, short-duration, small studies with internal monitoring. With no DSMB, the medical monitor or sponsor monitors internally with periodic safety review, and the IRB reviews at continuing review.